# Worked Example: One Afternoon with the Zoom Video SDK UI Toolkit

A developer is adding the Zoom Video SDK UI Toolkit to a web app bundled with Vite. She meets four obstacles in turn and checks each against the "Common Issues" troubleshooting page in the Zoom plugin for Claude.

On the first run, the area meant for the toolkit is blank. Her app uses a flex layout, and the page names a container without height as the common cause of blank or cropped rendering, noting that flex layouts often have this problem. She gives the container an explicit height, using the page's example value:

```css
height: 100vh
```

Now the interface appears, but without styling. The page's advice is to import the toolkit CSS, so she imports `@zoom/videosdk-ui-toolkit/dist/videosdk-zoom-ui-toolkit.css`. Because she uses a bundler, she also confirms that CSS handling is enabled, a check that the page suggests for Vite and Next.js.

Next, the session refuses to join. Following the page, she logs the join errors that the toolkit callbacks surface. She then applies its guidance on the JWT (JSON Web Token): it is to be generated server-side, its TTL (time to live) is to stay short, and clock skew, a difference between system clocks, is to be checked.

Finally, a designer asks her to rearrange every video tile and control individually. The page states that the toolkit is optimized for fast, prebuilt UI and was not meant to offer each internal tile or control as a first-class primitive. She tells the designer that a fully custom layout means moving to the raw Zoom Video SDK and building the UI themselves.